**Restricting unified Claude once separate chat and Cowork is deprecated**

Some Claude Enterprise organizations have a date on which the separate chat and Cowork experience is deprecated. An admin who wants narrower access afterward has two kinds of options. The targeted kind is to use custom roles to limit Claude in Chrome, Computer access, scheduled tasks, and connectors, all of which stay controllable. The blunt kind blocks unified Claude, the combined experience, altogether, and it takes away all chat access too: every custom role that the member holds must have Chat removed.